The Productboard connector for Claude can record customer input as feedback. According to its Claude marketplace listing, a user shares a customer email or call notes, and Claude logs them as feedback so that Productboard stays current. Productboard is the product management platform where teams capture customer feedback, plan features and initiatives, and write specs, and a workspace admin must turn on MCP access first.